**Can I reuse one agent architecture for every project my company builds?**

Probably not, if the projects differ much. Anthropic's guide "Building effective AI agents," in its chapter on common architecture patterns, says successful agent implementation depends on choosing the right models, technologies and architectural approach. Its example is a customer support agent handling routine queries, which needs a fundamentally different design than a multi-domain research system analyzing complex datasets. The guide's reason for learning the architectural patterns is practical: knowing them helps a team match technical complexity to business requirements and avoid over-engineering, which increases costs without delivering proportional value.